**Connections on the Claude Tag channel settings page**

Connections are listed on a Claude Tag channel's settings page, the page opened with the Configure link under any Claude reply. Adding one is restricted: only admins and channel managers can do it. This differs from the channel instructions on the same page, which organization members in the channel can edit by default. If something you need is locked, ask whoever manages Claude Tag for the channel.